**`agent.custom_tool_use`: steps from event to result**

`agent.custom_tool_use` reports that the agent called a custom tool, one that the client runs. With async tools on in Claude Managed Agents (beta), so that the agent keeps working during calls, the client proceeds as follows. It starts the tool only if the call is allowed. It continues to read the event stream while the tool runs. It sends `user.custom_tool_result` when the tool completes. A call that needs confirmation adds one step: `user.tool_confirmation` must be sent first, or the result request gets a 400 error.